**Q: Doesn't every vector search need an embedding API call first? I don't have a provider key yet.**

Not when the query is a document that already has a stored embedding. The Claude Cookbook's MongoDB Atlas example for Claude Managed Agents fetches a pending transaction and reuses its `embedding` field as the query vector, so its vector search demo makes no embedding API call. In Python with `pymongo`:

```python
query_doc = coll.find_one({"transaction_id": "txn-review-struct"})
hits = list(coll.aggregate(build_vector_pipeline(query_doc["embedding"], limit=3)))
```

`build_vector_pipeline` is the example's builder for a `$vectorSearch` aggregation that is filtered to decided cases. The seed data ships with precomputed embeddings, so this step runs with no provider key. It returned three precedents: `txn-struct-01`, `txn-struct-02` and `txn-struct-03`.